# Decision guide: should you build a zoom tool for Claude?

A zoom tool is a custom tool for the Claude API that crops part of an image and returns it magnified. The Claude Cookbook recipe published November 22, 2025 builds one in Python. Four questions help decide whether you need it.

**Can your agent already run code?** If Claude works inside an agent framework with code execution, you may not need to build anything. An agent that can execute code will typically write its own crop-and-magnify script when the need arises, which is the same pattern provided on demand.

**Do the answers depend on fine detail?** Unreadable labels are the obvious case, but fine geometry counts too. Claude sees images in 28×28-pixel patches, so two chart lines roughly 8 pixels apart span only part of one patch. Asking which is on top has no reliable answer at that granularity unless the region is enlarged, and a zoom tool addresses both kinds of error.

**Can you accept slower, costlier calls?** Every zoom adds a model round-trip, and each magnified image consumes visual tokens. You gain accuracy on detail-bound questions and pay in latency and token usage.

**Is the model strong enough for your hardest cases?** The tool restores detail but leaves the visual judgment to the model. The recipe's near-tie line-crossing question was tuned for claude-fable-5, the strongest chart reader in its benchmark. Smaller models missed it much more often, and claude-sonnet-5 got it right once in 10 attempts although it had the tool.

| Situation | Implication |
|---|---|
| Agent with code execution | A custom tool may be unnecessary |
| Tiny text or close lines, no code execution | Build the zoom tool |
| Tight latency or token limits | Weigh the cost of each zoom call |
| Near-tie crossings | Model choice matters along with the tool |